An IT administrator is asked by staff why another company has the new parallel-thread way of working in Claude while theirs doesn't. Her organization reaches Claude through Amazon Bedrock.

That access route is one of the exclusions. The redesigned Claude projects, announced in beta for Team and Enterprise plans on November 30, 2026, aren't available to some organizations. Anthropic names those with the HIPAA-ready configuration, those with zero data retention (Claude Code included), those with customer-managed encryption keys, those with some custom data retention settings, and those with access through a third-party provider, of which Amazon Bedrock is its example. Anthropic introduces these cases with the word "including," so they are not presented as a complete list. The administrator can tell her staff that their third-party access falls among the named cases.